**Slow or stuck?**

An operations engineer, Hana, runs overnight jobs through the TypeScript Agent SDK. Her watchdog kills any session that goes quiet, and it keeps killing healthy sessions that are in the middle of a long test suite. Heartbeats solve this. While a tool call runs in the main conversation, Claude Code emits a `tool_progress` message every 30 seconds with `heartbeat: true`, carrying the tool name and elapsed seconds. Her watchdog can reset its clock on each one.

```typescript
if (message.type === "tool_progress" && message.heartbeat) {
  lastSeen = Date.now();
}
```

The `heartbeat` field requires Agent SDK v0.3.214 or later. Tool calls made inside a subagent produce no heartbeats, so missing heartbeats for those calls don't show a stall. Before Claude Code v2.1.257, a foreground call to the Agent tool produced none either, which matters if her images pin an older release.